Claude Opus 4.7 marks the point where the word count behind 1M tokens changed, because the current Claude tokenizer arrived with that model. Under the current tokenizer, a million tokens corresponds to roughly 555k words, or about 2.5M Unicode characters. Models that came before it fit around 750k words in the same million tokens. All of these figures are approximations.